Yuki keeps two Claude Code sessions open while building a mobile app and has one send messages to the other. Today the receiving session refuses them, and a warning about a company setting appears.

The warning concerns `crossSessionInbound`, a key in Claude Code's managed settings, the policy her employer deploys to every developer's machine. It governs inbound cross-session messages. When the key is present but invalid, Claude Code treats it as `refuse`, the most restrictive value. Inbound cross-session messages are then refused until the value is fixed, and the developer sees a warning.

The repair belongs in the managed source where the invalid value sits. Yuki runs `claude doctor` to get the invalid entry's source and field, and passes those details to her administrator, who corrects the value and redeploys the policy.